The allowlist at a bike-share operator has one entry: any third-party tool named `unlock_dock` passes. A reviewer asks what happens if somebody connects a different server that offers a tool with that name.

It would pass too. In Inference hooks, the Claude Enterprise feature where an AI security server returns verdicts on Claude's tool calls, a rule should not allow a call on its name or `tool_info.type` alone, because another tool can have the same values. Only an `origin` (the scheme, host, and non-default port of the server's URL) with `verified_origin` set to `true` confirms the server's address.

In Python, with `block` as a `tool_use` block from a tool call frame:

```python
info = block["tool_info"]
confirmed = (
    info.get("origin") == "https://docks.example.com"
    and info.get("verified_origin") is True
)
```

When `origin` is absent, `confirmed` is false, which fits: a missing origin means unknown.